**Q: My dispatcher looks for `text_editor_20250728` in Claude's tool calls and never fires, even though that's the tool I enabled. What am I missing?**

You are matching on the wrong one of two strings. The text editor tool's definition in a Messages API request has a `type` and a `name`, and they differ. In Python:

```python
tools=[{"type": "text_editor_20250728", "name": "str_replace_based_edit_tool"}]
```

Claude's `tool_use` blocks carry the `name` value, and their own `type` field is simply `tool_use`:

```json
{
  "type": "tool_use",
  "id": "toolu_02B19r91rw91mr917835mr9",
  "name": "str_replace_based_edit_tool",
  "input": {"command": "view", "path": "src/"}
}
```

Route on `name` equal to `str_replace_based_edit_tool`, and keep `text_editor_20250728` as the `type` in the tool definition that you send.